`user.message` and `user.interrupt` are the two events for intervening in a Claude Managed Agents (beta) session with an active outcome, a goal graded against a rubric. `user.message` is optional and directs the agent's work as it progresses. `user.interrupt` pauses the outcome, marks the `result` (`Result` in C# and Go) of `span.outcome_evaluation_end` as `interrupted`, even when evaluation hadn't begun, and allows a new outcome to start. If neither is sent, the agent iterates by itself until it succeeds or runs out of iterations.